# Design note: administrator controls in Claude Code 2.1.118 and 2.1.119

**Goal.** Standardize Claude Code across a team's machines using controls that shipped on April 23, 2026, in versions 2.1.118 and 2.1.119.

**Version pinning.** We choose the `DISABLE_UPDATES` environment variable over `DISABLE_AUTOUPDATER`. Added in 2.1.118, it is the stricter of the two: it blocks every update path, and that includes a developer typing `claude update` by hand.

**Plugin marketplaces.** Our blocklist lives in the managed setting `blockedMarketplaces`. A security fix in 2.1.119 made it enforce `hostPattern` and `pathPattern` entries correctly. Because our list depends on those entry types, machines must reach 2.1.119 or later before we freeze updates.

**WSL on Windows.** Version 2.1.118 introduced the `wslInheritsWindowsSettings` policy key, which lets Claude Code in WSL inherit the managed settings defined on the Windows side. We use it for developers who work inside WSL.

**Auto mode rules.** Custom entries in `autoMode.allow`, `autoMode.soft_deny` or `autoMode.environment` replace the built-in list. Release 2.1.118 added the `"$defaults"` entry, which keeps the built-in rules and places custom rules alongside them. We include it in each list we customize:

```json
{
  "autoMode": {
    "soft_deny": ["$defaults", "<custom rule>"]
  }
}
```

**User preferences.** As of 2.1.119, choices made in `/config`, such as theme, editor mode and verbose, were saved to `~/.claude/settings.json` and took part in the project, local and policy override precedence. A developer's `/config` choice is therefore subject to the same layering as other settings, and support staff should look at those layers when a preference seems not to apply.